**Q: After an MCP server refuses a call with `insufficient_scope` and I re-authenticate in Claude Code, which scopes actually get requested? I have `oauth.scopes` set for that server.**

Your setting wins. When `oauth.scopes` or `authServerMetadataUrl` is set for the server, Claude Code requests that setting's scopes during re-authentication. When neither is set, Claude Code requests the scope that the server named in its HTTP 403 `insufficient_scope` refusal.

In your setup, look at the scope in the message:

```text
MCP server "<name>" needs additional permissions (scope: "<scope>") — run /mcp to re-authenticate
```

If that scope is missing from your `oauth.scopes`, add it there. To authenticate again, run `/mcp`, select the server, and use its menu.